**What `init_skill.py` generates**

The `init_skill.py` script of the skill-creator skill, in Anthropic's financial-services repository, does four things. It creates the skill directory at the specified path. It generates a SKILL.md template, the required file of every skill, with proper frontmatter and TODO placeholders. It creates the example resource directories `scripts/`, `references/`, and `assets/`. Finally, it adds example files in each of those directories, which can be customized or deleted.

```bash
scripts/init_skill.py <skill-name> --path <output-directory>
```